**Q: New to managing Linux desktops here. Is it fine to drop `deploymentMode` into Claude Desktop's managed settings on every machine today, before they've all upgraded?**

Wait for each machine to update first. The `deploymentMode` key, which restricts a device to third-party inference (`3p`) or standard Claude Desktop (`1p`), requires Claude Desktop 4.16336.0 or later. On Linux, an earlier version treats it as a key that it doesn't recognize. The managed configuration lives at `/etc/claude-desktop/managed-settings.json`, and the order to follow is per device: update Claude Desktop on that device to 4.16336.0 or later, then add `deploymentMode` to that device's file.